**`data/tls.crt`: how the MCP tunnel server certificate is made**

`data/tls.crt` is the 90-day server certificate in a manual Docker Compose install of MCP tunnels on Claude Platform (research preview). A first command creates the RSA 2048 key `data/tls.key` and a certificate signing request (CSR) named for the tunnel domain. A second signs it with your CA. Extensions come from `data/tls.ext` through `-extfile`, since `-copy_extensions` exists only in OpenSSL 3.0+ and the command should also run on 1.1.x.

```bash
openssl req -newkey rsa:2048 -nodes \
  -keyout data/tls.key -out /tmp/server.csr \
  -subj "/CN=${TUNNEL_DOMAIN}"
openssl x509 -req -in /tmp/server.csr \
  -CA data/ca.crt -CAkey data/ca.key -CAcreateserial \
  -out data/tls.crt -days 90 \
  -extfile data/tls.ext
```